Open questions, in Tribe AI's Brand Voice plugin for Claude Cowork, are unresolved brand positioning decisions flagged during guideline generation. They are stored in the guidelines under an "Open Questions" section. The plugin's brand-voice-enforcement skill has Claude check for them when generating content. If the content touches one, Claude notes it and applies the agent's recommendation from that open question unless the user specifies otherwise. Claude suggests resolving the question if it significantly impacts the content.